**Can my MCP tool keep variables in memory while it waits for the user's answer?**

*Surely the follow-up comes back to the same server process that asked the question?*

Under SEP-2322, the Model Context Protocol proposal for multi round-trip requests created 2026-02-03, you cannot count on that. The new style of elicitation (a server asking the client for more information) involves two tool calls: the original one, and a retry that carries the client's answers in `inputResponses`. Tool code cannot assume that the same process handles both. The proposal says examples and SDKs need to support this style going forward. State can travel through the client in `requestState`, which the server must validate. The current MCP specification is the authority on any requirements that changed after the SEP became Final.